Setting `permissions.denyInsteadOfPrompting` to `true` in Claude Code has a second effect besides denying tool calls that would have waited at a permission prompt. It also takes away Claude's question and plan tools. For that reason, Anthropic advises leaving the setting off when you want Claude to ask. Its purpose is to make unattended sessions stop less often, and losing those tools comes with turning it on.